An app that lists, gets, adds, updates and deletes Zoom Phone provision templates calls five endpoints with five distinct OAuth scopes. The list endpoint has a plural name, while the other four share the singular `provision_template`. No unsuffixed form is given for any of them. These are the `:admin` forms from the Provision Templates table of the granular scopes reference in the Zoom plugin for Claude, and each also exists ending in `:master`:

```
phone:read:list_provision_templates:admin
phone:read:provision_template:admin
phone:write:provision_template:admin
phone:update:provision_template:admin
phone:delete:provision_template:admin
```